**Resolves to** is the line in the Claude Console that previews the full URL of a tunneled MCP server as you add it to a Claude Managed Agents agent. It combines two entries with the domain of the MCP tunnel (Claude Platform, research preview). **Subdomain** holds the name that your proxy's `routes` map sends to the server, for example `wiki`. **Path** holds what the server expects, for example `mcp`. With those values the line should read `https://wiki.abcd1234.tunnel.anthropic.com/mcp`.